**My Discord bot for Claude Code is already on `allowlist`. I think I can add a teammate without turning pairing back on. Correct?**

Correct. The Discord channel plugin has two ways to add someone. One is pairing: the person sends the bot a direct message, and you approve them with `/discord:access pair <code>`. The other uses their ID directly. Enable Developer Mode in Discord (User Settings → Advanced), right-click the person, choose Copy User ID, then run:

```
/discord:access allow <id>
```

When the policy is already `allowlist`, which is the locked state, the `/discord:configure` skill calls Copy User ID the clean path and says there is no need to reopen pairing.